To find out which agent and session produced a memory, a developer can consult a detailed log in which every change is tracked. If something needs undoing, an earlier version can be restored through a rollback, and content can be redacted from history. Anthropic provides this audit log, along with rollback and redaction, for memory in Claude Managed Agents.